Prefilling is a Claude prompting technique in which the developer writes the beginning of the `Assistant` turn in the wanted format. It has two effects: the friendly preamble is bypassed, and the developer's structure is enforced. An XML report could be prefilled like this:

```xml
<report>
    <summary>
        <metric name=
```

Claude 4.6 and later models and Claude Mythos Preview do not support prefilling, so the technique applies only to models that still accept it.